To start sourcing from a quality finding, Anthropic's claude-for-manufacturing plugin must know which part and which vendor are involved. The mandatory identifiers are `supplier_name`, `supplier_id` with `supplier_id_verbatim`, and `part_number` with `part_number_verbatim`. A revision in `part_revision` can be null, yet sourcing cannot proceed without it. The implicated lot (`lot_number`), the purchase order it arrived on (`purchase_order`) and the quantity (`qty_affected`) carry the "Degrades" label, a quantity needs its `uom`, and `received_at` can be omitted. These rules belong to the supplier-caused flag contract.